`mcp_servers` (`mcpServers` in Java and PHP, `McpServers` in C#, `MCPServers` in Go) identifies the MCP servers in play for a Claude Managed Agents (beta) session. In a `limited` environment with `allow_mcp_servers` off, a session update that changes this field triggers a host check. It is the same check that runs at session creation, where the request is rejected if any MCP server's host is missing from the environment's `allowed_hosts`.